A 12-month horizon frames the rating in an initiation report drafted with Anthropic's initiating-coverage skill. Beside it the report shows a dated current price, a price target, the percentage upside or downside, and one of BUY, HOLD or SELL. Near-term, medium-term and long-term catalysts are also listed, and each one carries a timeframe. In the skill's report template these fields form the Price Target & Recommendation block. The anthropics/financial-services repository, which holds the template, states that every output is staged for human sign-off and that nothing in it is investment advice.